**Q: Need per-case scores by round plus a way into the traces. Does `build-report-lite.mjs` give me that?**

Yes, that is what it produces. `build-report-lite.mjs` is the report builder that the claude-api skill's `/claude-api hillclimb` loop falls back to when the full viewer, `build-report.mjs`, isn't on disk. Run on a flow directory (`.claude/hillclimb/<flow>/`), it writes a summary table followed by per-case rows. Each row shows the primary metric for every round and links to the trace files.

Only the primary metric appears there. Guardrail, perf, `$/run` and `spend` columns live in the status table at the top of `narrative.md`. Trend charts, side-by-side transcript comparison and per-round diffs belong to the full viewer's report.